Priya manages growth for an online furniture shop. Her director wants to know why fewer visitors finish buying this quarter, and he distrusts any number he can't see evidence for. She would like Claude to run the analysis on the behavioral data her company already collects and also show the real visits behind it.

The Fullstory connector on the Claude marketplace fits this. Its tagline is "Product analytics with receipts." Once it is added to Claude, Claude can build segments (groups of users), compute metrics and analyze conversions from Priya's Fullstory data, and afterwards pull the actual sessions that support those figures. The receipts are the sessions: she can bring her director both a figure and the recorded visits that produced it.